Nobody on the team behind a tabletop-campaign assistant knows yet whether Claude will keep the right lore when it reorganizes the agent's notes. A full year of game nights is waiting to be processed.

The reorganizing job is a dream, in research preview on Claude Managed Agents. The recommended path is to start with a small batch of sessions and scale up once the curation quality is satisfying, since cost rises roughly linearly with session number and length. A first trial in the Python SDK:

```python
dream = client.beta.dreams.create(
    inputs=[
        {"type": "memory_store", "memory_store_id": store_id},
        {"type": "sessions", "session_ids": [session_a, session_b]},
    ],
    model="claude-opus-5-6",
    instructions="Keep recurring characters and places; ignore dice results.",
)
```

Once the dream is `completed`, the team reviews the output memory store in the Claude Console. The input store is never modified, so a poor result can be discarded. Later runs can take up to 100 sessions.